**`vN/change.patch`: choosing the diff base**

`vN/change.patch` is cut so that each hunk reads as an edit the developer can apply straight to their repo. In eval hill-climbing on a Claude-powered app, three rules follow:

- Use real source paths, not a scratch copy under `.claude/hillclimb/`.
- If the loop is iterating on a temporary copy, diff the original file.
- If the artifact is brand new and has no prior version, diff against `/dev/null`.